**I'm new to this, so maybe it's obvious, but why can't I just have a bunch of Claude agents read every file and tell me what imports what? That seems easier than writing a parser for the Claude Code Migration Kit's first step.**

The kit's dependency-map prompt, `prompts/01-dependency-map.md`, rules that out explicitly. When agents read files and report imports, "you get a different map every run, and you can't verify a nondeterministic artifact." The prompt instead tells Claude to write a deterministic script that parses your dependency mechanism, meaning imports, include directives or build files. The script emits one edge per line, where an edge is a dependency between two files. Agents still read source files in this step, but only afterward, as reviewers who check samples against the map the script produced.